**Extra machines for the spring rush**

Orders flood a garden-seed retailer every March. Its product-question agent uses Claude Managed Agents (beta) in a self-hosted environment, with one permanent machine and temporary ones rented to clear backlogs. The temporary machines currently shut down on a two-hour timer, which rarely matches the real workload.

The work poller can mark the end of the backlog. This SDK helper (Python: `work.poller()`; TypeScript: `new WorkPoller()`; Go: `environments.NewWorkPoller()`) polls the work queue and gives your code each claimed session. Its `drain` option (Go: `Drain`) decides whether it stops polling once the queue is empty or keeps waiting for new work.

Turn `drain` on for the rented machines, and have the retailer's own script shut each one down after polling stops and its claimed sessions are finished. Turn it off on the permanent machine, which should keep waiting for the next customer question.